A news monitoring company runs thousands of articles through the Claude API overnight, and the digest must be ready by 6 a.m. An engineer has been timing single articles one after another on a laptop, then guessing when the whole run will end. For a job with a finish time, the latency that usually matters is the whole job's wall-clock time at production's concurrency.

Wall-clock time is the elapsed time from the job's start to its end, and concurrency is how many requests run at once. The `/claude-api latency-optimize` workflow takes this measure as its default for such jobs and states it as an assumption. To judge a change, the engineer times the job with as many simultaneous requests as production uses, with the current setup timed beside the change on the same tasks, and checks the result against the finish time.